Two rules govern the agent behind a concert-ticketing back office: some tools always wait for a manager, and the server judges the rest call by call. To explain why a given call waited, the developer keeps a lookup table that mirrors the agent's configuration, and it goes stale after every change.

In Claude Managed Agents, most tool-use events already hold that explanation in an `evaluation` object. Its `type` names the permission policy that produced the outcome, such as `always_allow`, `always_ask` or `auto`. Under `auto`, the object adds the server's determination as a nested `evaluated_permission` object, and `ask` and `deny` outcomes include a `reason_code`:

```json
{
  "type": "auto",
  "evaluated_permission": { "type": "ask", "reason_code": "indeterminate" }
}
```

Reading `evaluation.type` replaces the lookup table. Because most events carry the object and some don't, the code checks that `evaluation` exists first.